**The leak that exposes MCP request payloads**

Model Context Protocol (MCP) request payloads could become readable to an outsider who manages to pose as the proxy in your network. In MCP tunnels on Claude Platform, a research preview, that impersonation is possible for someone who obtains two items together: any one of your TLS private keys and your tunnel token. Your organization guards both as high-value secrets, and it is expected to tell Anthropic about a suspected breach.